**Where an artifact folder came from and where it went**

The origin and destination of a moved artifact folder can be read from its `claude_artifact_folder_moved` activity, which the Claude Compliance API returns at `GET /v1/compliance/activities`. The direct container before the move is in `previous_parent_claude_artifact_folder_id`, and the direct container afterward is in `parent_claude_artifact_folder_id`. A missing destination field means that the folder ended up in no other folder. A missing origin field is ambiguous: either the folder sat in no other folder beforehand, or its earlier container could not be determined.